**Why the init message lists `Task`**

An application on the TypeScript Agent SDK that reads the `tools` array of the `SDKSystemMessage` init message finds an entry named `Task` for the tool that spins up a new agent to work through complex, multi-step jobs on its own. That entry is kept for backward compatibility with the tool's earlier name. Whenever the session has the tool available, `Task` continues to be accepted as an alias. The current name of this built-in tool is `Agent`.